`enforcement_status` summarizes the open enforcement actions on a Claude API user profile. Its value is `banned` while a ban is open, `restricted` while any other action is open, and `unrestricted` when no action is open. Treat any value outside those three as `restricted`. The field is left out of responses when the request's `anthropic-beta` header has `user-profiles-2026-09-04` or an earlier user profiles beta.